An observability engineer renews the client certificates on her team's machines. API requests from running Claude Code sessions move over to the new certificate, but the server that gathers usage telemetry still sees the old one.

The cause is that Claude Code's OTLP telemetry exporters, the components that send telemetry to a collector, keep the certificate they loaded at first use. The in-session reload of the mutual TLS (mTLS) client certificate and key, which from v2.1.232 happens when an API request fails with a connection-level error, doesn't change the certificate those exporters hold. For a rotated certificate to reach the telemetry collector, Claude Code has to be restarted. She adds a step to her rotation plan asking developers to restart Claude Code once the new files are in place.